Before pitching a project to his board, the technical founder of an equipment rental startup wants evidence. He asks what real teams have done once their agents could remember earlier sessions.

When Anthropic announced memory for Claude Managed Agents in public beta, it reported three uses: teams had been using memory to close feedback loops, speed up verification, and replace custom retrieval infrastructure. It named four companies. Netflix agents carry context across sessions, including human corrections made mid-conversation. Rakuten's long-running agents avoid repeating past mistakes, cutting first-pass errors by 97%. Wisedocs sped up document verification by 30% by remembering recurring document issues. Ando captures how each organization interacts instead of building memory infrastructure itself. The founder should present these as results reported by Anthropic and those customers.